**When Claude's web search tool runs**

Claude's built-in web search tool becomes available once its schema (type `web_search_20250305`, name `web_search`) is included in the tools list of a request. From that point Claude automatically decides when to search, based on the question it was asked. The Claude Academy course "Claude with Google Cloud's Vertex AI" gives the example "What's the best exercise for gaining leg muscle?", which might trigger a search for current fitness research. The question might lead to a search, but the choice is Claude's.